**Our tool list is assembled from a registry, and the order varies from one request to the next. I was told tools must be sent identically for preserved thinking on Claude Fable 5.1. Do I have to sort them?**

Sorting isn't needed for this check. The Claude API's prefix check, which tests whether the content before a replayed `thinking` block has changed, accepts a reordered tool list. What it does compare is the definitions and the membership. Editing a tool's name, description or `input_schema` invalidates earlier thinking, and so does adding or removing a plain tool. As long as your registry yields the same tools with the same text each time, their position in the list can shift without breaking the check.